Kenji writes to Claude Code in Japanese and reaches it through Vertex. His sessions are heavy with source code, and the automatic compaction of long conversations used to begin later than it should have. He also avoided typing anything while it was running, unsure when his message would be read.

That feature is auto-compact, and Claude Code 2.1.353 (December 18, 2026) improved it on Bedrock, Vertex and Foundry, as well as for users who have telemetry off. Two things changed. Auto-compact no longer starts too late when the conversation holds code or non-English text. Messages sent while it runs are read by Claude right after it finishes.

Kenji can confirm that he has this release or a later one with `claude --version`, and then send messages during compaction without waiting.